**Cleaning up after pointing the CLI at a test address**

A developer who aimed the `ant` CLI at another address for an experiment on Claude Models on Google Cloud (Anthropic managed) should undo it afterward, because the overriding URL gets the Google token along with the requests. The general `--base-url` flag and `ANTHROPIC_BASE_URL` aren't involved, since the CLI doesn't use them on this platform. The override comes from `--google-cloud-base-url` or `ANTHROPIC_GOOGLE_CLOUD_BASE_URL`, and a forgotten export of that variable is the thing to unset.